"Events" is the name that Claude Managed Agents (beta) gives to messages passing between your application and the agent. Three examples are user turns, tool results and status updates. Events form one of the feature's four core concepts, next to the agent (the model, system prompt, tools, MCP servers and skills), the environment (where sessions run) and the session (a running agent instance).